**Q: `programs.efs.status` says `active`, yet `data_retention_exemption` has been `inactive` for an hour. Should I pull the customer's mark and start over?**

Leave the mark where it is. When a zero data retention (ZDR) customer shows `active` in `programs.efs.status` while the `data_retention_exemption` feature remains `inactive` for more than a few minutes, your platform should stop ZDR for them. An hour is well past that point, so move their requests for models under your ZDR terms to 30-day retention.

The mark stays because ZDR shares it with Enterprise Frontier Safeguards (EFS), and taking it off would end the customer's EFS approval. This differs from a `rejected` status, where you do remove the mark.